"Summarize this in three bullets" was all that a journalist typed after attaching a long report to her chat with Claude Opus 5.6. A notice then told her that another model had answered, although her message was harmless.

The cause may be in the attachment. Claude Opus 5.6, Opus 5.5 and Opus 5 run automated safety checks, called classifiers, on every user request, and those checks review everything the model reads. Besides her latest message, that includes memory, content from connectors, web search results and files. A fallback, in which Claude re-runs the request on a less capable model, can therefore be triggered by content that she never typed. To understand the switch, she should look at what the report contains and at anything else Claude pulled into the conversation, and not only at her own wording.